`ANTHROPIC_IDENTITY_TOKEN_FILE` is the environment variable that points the Anthropic SDK to the identity token file used in Workload Identity Federation, where an identity provider's JWT is exchanged for a Claude API access token. The SDK rereads this file on every exchange, so rotated projected tokens are picked up automatically. Kubernetes service-account tokens are an example: they rotate well before the expiry time in their `exp` claim.